At the moment a Claude Managed Agents (beta) session is created, the agent has taken no turn. Nothing can be interrupted, which rules out `user.interrupt`, and nothing can be answered, which rules out `user.custom_tool_result`, `user.tool_result` and `user.tool_confirmation`. These restrictions apply to `initial_events`, the list of opening events on the session create request. One more gap matters to anyone reusing a list from a scheduled deployment: that deployment's `initial_events` takes `system.message`, while a session's does not.